**I have survey numbers, notes and a few tables. Send them to Claude as I find them?**

My data is scattered, so I was going to post each piece to the chat as I dig it up and ask for the analysis at the end.

**Answer:** Gather it first. For research and analysis in the Claude apps, provide all the relevant data in a single, well-structured message. Posting pieces one by one spends several messages from your plan's allocation where one would do. Organize the survey numbers, notes and tables so it's clear what each part is, and state your research question and focus areas with them. That one organized message is the efficient way to work within your usage limits.